**Where to set a proxy for Linux update traffic**

To route the update check and download through a proxy on a Linux device running Claude Desktop on 3P, configure the proxy in the package manager. The managed keys `egressProxyUrl` and `egressProxyPacUrl` are not what this traffic follows on Linux. The package manager's own proxy configuration decides the route for app updates.